**Q: Retrying with the same JWT works for one of our identity providers and gets refused for the other. Both use Anthropic's Workload Identity Federation. What differs?**

Decode both tokens and look for a `jti` claim. Workload Identity Federation has a single-use check that applies only to assertions (the JWTs you exchange) carrying `jti`. Such a token can be exchanged once per issuer, and Anthropic rejects a repeat exchange with the same `jti` as a replay. A JWT with no `jti` isn't subject to the check.

The other thing to compare is each issuer's `check_jti` field, which controls the check and is enabled by default. Where it's on and the tokens include `jti`, a retry after a completed exchange needs a JWT with a new `jti`.